**Q: I've worked with Zoom Phone scopes for years. Revenue Accelerator presumably has the same `:master` variants for its accounts and conversations endpoints?**

Not in the granular scopes reference of the Zoom plugin, a partner-built Claude plugin in Anthropic's knowledge-work-plugins repository. There, Zoom Revenue Accelerator OAuth scopes start with the prefix `zra:`, and the Accounts and Conversations endpoints are listed with unsuffixed and `:admin` scopes but no `:master` scopes. "Get indicators settings", for example, uses `zra:read:indicator` or `zra:read:indicator:admin`. One endpoint departs from that two-form pattern: "Get a user's playlist" lists only the unsuffixed `zra:read:list_conversation_playlists`, with no `:admin` version. A scope list modeled on Zoom Phone, where `:master` forms are common, would contain strings that the reference does not give for these endpoints.